Dispatch code for computer use has to look in the right field to learn whether Claude wants a click, typed text or a screenshot. With the earlier `computer_20251124` tool on the Claude API, that field is `input.action`. A block carrying `"toolset_name": "computer"` comes from the other form, where the block's own `name` is the action, as in this abbreviated call:

```json
{"type": "tool_use", "name": "type", "toolset_name": "computer"}
```

That form is the computer toolset, `computer_toolset_20260801`.